**What a Claude API webhook tells you about the resource**

An event name and a set of string identifiers are what a Claude API beta webhook defines for an agent, deployment, deployment run, environment or session event; further properties of the resource are not among the defined fields. The payload's `data` object says which event happened in `type`, which resource triggered it (`agent_id`, `deployment_id`, `deployment_run_id`, `environment_id` or `session_id`), and which organization and workspace apply through `organization_id` and `workspace_id`. A deprecated `id` is included as well, and events about session threads also carry `session_thread_id`.